**When the requester can also grant the request**

A call that is waiting for your confirmation can be confirmed by the very script that made it, provided the script's calls can use the right credential. Scripts are how the agent calls tools under async tools in Claude Managed Agents (beta), and each script can act with whatever credentials its calls can use. The AWS or Google Cloud credentials of a self-hosted worker enable this. So does a Developer API key or a Claude API access token, and neither of those should be handed to the agent.